Computer use in Claude Code entered beta on Team and Enterprise plans according to an entry that Anthropic published in the Claude changelog on December 4, 2026. The entry described the rollout as gradual and limited to eligible Team and Enterprise organizations. With the feature, a user can direct Claude to click and type in desktop apps that the user approves.